**Why relinking often fails to clear a linked billing 403**

Asking a customer to link the same Claude organization again repairs one of four possible causes of a particular Claude API refusal: the case where you turned off operator-only authentication. It does nothing for a wrong credential, a problem with the customer's organization, or something visible only to Anthropic. Diagnose in sequence: credential first, then the operator-only setting, then the organization, and finally an escalation to Anthropic. On `/v1/messages`, this refusal in Claude Platform linked billing (beta, for billing requests to customers) has status `403` and carries `user_profile_not_billable` in `error.details.error_code`.